A restriction or ban that is open on a user profile can block Claude requests attributed to it. A user profile is the record for one end customer, and requests reference it by ID. Amazon Bedrock and Claude Models on Google Cloud (Google managed) are both able to refuse requests for a profile while it has an open restriction or ban.